Claude selects an Agent Skill based on a short piece of metadata, and wording without specific capabilities or triggers gives it little to go on. A line such as the one below does not say which files are handled, what is done to them or when the Skill applies.

```yaml
description: Does stuff with files
```

`Processes data` and `Helps with documents` share the same weakness. All three are vague values for the `description` field in `SKILL.md` and should be avoided.